A session budget is the Claude Managed Agents (beta) feature for enforcing a spend limit. It is a hard dollar cap applied at public list rates. The platform continuously prices what the session consumes, and once that list cost reaches the cap, each thread is paused before it makes its next model request. A budget's amount is written in cents, so `"500"` means $5. Setting a budget is the recommended alternative to polling the session's usage and stopping the session from your own code.